Gut-feel estimates fill the cost column of an ad-copy generator's test plan: the developer guessed how many tokens each Claude model tier would use at each effort level, with no runs behind the numbers.

An eval-driven cost search on the Claude API never projects from priors alone. Projections decide which cells are worth running, since only cells projected under the incumbent's cost (the cost of the current passing configuration) get probed. Early projections in one measured program ran about 2× optimistic. Optimistic numbers under-prune: cells that really cost more than the incumbent look cheap enough to test and stay in the walk.

Replace each guess with billing texture, meaning the tier's token prices times a token profile that was actually measured, at the same effort level as the candidate cell.